When an outage hits and all clients retry at the same moment, a team learns that its backoff strategy (the waiting rule between retries) needs tuning. An earlier lesson for teams writing error handling by hand is that an overly aggressive first retry mechanism creates cascade failures. Both warnings about hand-built retry logic come from Anthropic, which set them out in "How to integrate APIs seamlessly," dated October 27, 2025.